**I decoded one of our gateway tokens and its `exp` is an hour away, yet self-hosted Claude Managed Agents replaced it after a few minutes. What's deciding that?**

Check the `expires_in` value in your token endpoint's response. With the `oauth_exchange` supplier, `inference.credentials.exchange.expiry` (`CMA_INFERENCE__CREDENTIALS__EXCHANGE__EXPIRY`) selects where the lifetime is read. Its default, also named `expires_in`, compares the response's `expires_in` with the token's `exp` claim and takes the earlier one. A short `expires_in` therefore wins over a distant `exp`.

To rely on the claim and nothing else, choose `jwt_exp`:

```yaml
inference:
  credentials:
    exchange:
      expiry: jwt_exp
```

With either value, the server stops using a cached token ahead of expiry by the amount in `inference.credentials.renew_before`, which defaults to `90s`.